**Q: I have connectors set up on my claude.ai account. Can Claude use them in a Slack group DM, and could my coworkers in the chat end up using them too?**

Claude Tag can use them under certain conditions, and your coworkers' requests can't. First, the personal connectors in channels feature has to be on for your organization. Where it is on, Claude can use the connectors on your claude.ai account in a group DM (a Slack direct message among several people) for a task that you ask for, and only after you allow it.

Only your own requests use your connectors. When someone else in the same group DM asks Claude for something, that request doesn't use the connectors on your account.